**Q: If model A generates tokens faster than model B on the Claude API, can I assume A finishes my jobs first?**

No. A faster Claude model isn't automatically a faster task. Generation speed is one factor; the number of tokens written and the number of calls made matter too. Model A can hand its advantage back by writing several times as many tokens as model B for the same job, or by taking more calls in an agent loop to reach the answer.

To see which one wins for your workload, run both on your eval and compare seconds per completed task. Record output tokens per task beside that number, so you can tell when extra output is what used up the speed.